`NO_PROXY`, the variable that lists hosts for Claude Code to reach without the proxy, needs no loopback entry for the sake of local WebSocket connections. Claude Code never routes its WebSocket connections to `localhost`, `::1`, or `127.0.0.0/8` through the proxy. The exemption covers WebSocket connections to those three destinations specifically.